Owners of a Claude Enterprise organization can end a member's sessions, trusted devices and OAuth tokens, and remove the member's push-notification registrations, without writing code or holding a key. These are the same items that the Admin API's beta sign-out endpoint clears. For the owner's own sessions the route is different, going through account settings in claude.ai, since this action doesn't work on one's own account. It appears as **Sign out everywhere** on the Members page of claude.ai organization settings, at https://claude.ai/admin-settings.